`text_editor_code_execution_tool_result` is the block that returns the outcome of a file operation in the Claude API's code execution tool. The type of its `content` depends on the command that Claude ran:

- `view` gives `text_editor_code_execution_view_result`, with `file_type`, `content`, `num_lines`, `start_line`, and `total_lines`.
- `create` gives `text_editor_code_execution_create_result`, with `is_file_update`.
- `str_replace` gives `text_editor_code_execution_str_replace_result`, with `old_start`, `old_lines`, `new_start`, `new_lines`, and `lines` in diff format.